**I'm new to Claude Code command files. How does commit-push-pr in the anthropics/claude-code repository tell Claude what my repo looks like at the moment?**

It uses a part headed "Context" in `.claude/commands/commit-push-pr.md`, which gives the repository's current state through three shell commands. Each one is written as an exclamation mark followed by the command in backticks:

```
- Current git status: !`git status`
- Current git diff (staged and unstaged changes): !`git diff HEAD`
- Current branch: !`git branch --show-current`
```

The first line supplies the current git status. The diff line uses `git diff HEAD` and is labelled as covering both staged and unstaged changes, while `git branch --show-current` provides the branch you are on. The task instructions that follow begin "Based on the above changes", pointing back to this context.